Claude Security, Anthropic's vulnerability scanning product, can send its findings to Slack, Jira, or any ticketing system via webhooks. It can also export results as CSV or Markdown for tracking and audit. When a team dismisses a finding and documents the dismissal, that decision carries forward, so triage decisions made in Claude Security stay visible wherever the team works.